A lab manager at a sensor company writes up a colleague's new idea and runs it through a screening tool. She is not a lawyer, but the company keeps one on call, so she wonders whether the memo will treat her like counsel. It will not. The `/invention-intake` skill in the ip-legal plugin of Anthropic's claude-for-legal GitHub repository gives invention disclosures a first-pass screen, and it includes a "non-lawyer gate." When the user's role is non-lawyer, the skill tells Claude to end the invention screen memo with a fixed notice. The gate applies "with or without attorney access," so having a lawyer available does not remove it. The notice sits at the close of the memo and says that the screen is not a patentability opinion and that the filing decision belongs to a registered patent attorney or agent.